Cleanup comes last when a leaked connect token that you store yourself is replaced on a Helm-installed Claude Enterprise MCP tunnel. You begin by noting the old Kubernetes Secret's name, then put the fresh token in a separate, new Secret. Next you point your values at that Secret, apply, and confirm that the pods read the new one and no other. Only then is the old Secret deleted; the `mcp-tunnel` Secret (or the one with your own install name) stays. The value that you read at the start and edit midway is `tunnel.connectTokenSecret`.